`read:compliance_user_data` is the scope that a Compliance Access Key must carry to call the Compliance API session endpoints, which list Claude app and agent sessions and return their transcripts for Claude Enterprise organizations. The chat, file, and project endpoints of the Compliance API use this same key and scope. Retrieving session transcripts therefore requires no new key, scope, setting, or client update.